**Questions and answers: Brandon Fuller's advice on running an agent fleet**

Brandon Fuller is CTO of ABC Legal, a U.S.-based legal document delivery company that uses Claude Managed Agents. His advice below comes from Anthropic's customer story of August 17, 2026.

*Why put business rules in a repository?* Fuller's reasoning is that LLMs are text engines. "The more of your business you can turn into text in a repo, the more leverage agents give you." He extends this beyond software to prompts, schemas, dispatch rules, notification templates and business configurations.

*How do people stay in control?* He treats the pull request (PR), a proposed change that someone approves before merging, as the control surface. Line-by-line comments, approval workflows and immutable audit trails come with version control and suit both AI and human review.

*Should a team try scheduled tasks first?* Fuller's advice is to skip them. ABC Legal spent real time on scheduled tasks and local routines, largely because Managed Agents had only just launched in beta, and he would now go straight to Managed Agents.

*What was hardest?* Git was a bigger hurdle than the AI. Business users had to get comfortable cloning a repo and working with pull requests, and he would like tooling to ease that.

*Should everything be automated?* Not in his view. Agents carry real cost, so teams should weigh value over cost, pick tractable problems, and be ready to say a task is not worth an agent.

*What was ABC Legal building next?* When the story was published, in-flight work included a service photo reviewer, a PagerDuty triage agent, a daily KPI digest and expanded Tuner loops, in which a weekly agent drafts prompt or config changes. Notification templates, event routing rules and dispatch logic were further "X-as-code" candidates for moving into repositories.